**Refused in production, replayed from staging**

A team with separate production and staging workspaces can't take a credit token from a production refusal and redeem it from staging. With Claude Platform's fallback credit beta (`fallback-credit-2026-07-01`), the token that accompanies a refusal has to be presented from the same workspace when the request is retried on another model. Sending the retry from production, where the refusal happened, resolves the problem. The attempt from staging fails with a 400 `invalid_request_error` that reads `fallback_credit_token: does not belong to this workspace`.